**`inference_geo` across a multiagent setup in Claude Managed Agents**

`inference_geo`, set in the `model` of an agent definition, pins the agent's inference geography. In Claude Managed Agents (beta), a lead agent and every agent in its `subagents.predefined_agents` or `workflows.predefined_agents` must pin the same geography, or none of them can pin one. A mismatch in either list is rejected with a 400 validation error. The check runs when the agent is saved, and again when a session-create override changes any of the pins. These lists require the `multiagent_20261001` type, unavailable on Amazon Bedrock.